Marco runs the website for a small design studio, and every visit to the bare domain is forwarded to the `www` address. Browsers handle it invisibly. Now a teammate wants to publish an MCP server under the studio's domain, and the login keeps failing although the verification file opens fine in a browser.

The forwarding rule is the likely cause. HTTP verification for the official MCP Registry (in preview) requires `/.well-known/mcp-registry-auth` to answer `200 OK`. The Registry does not follow redirects, so any `3xx` response fails verification, including a `301` or `302` to another host or path. The login error may show this as `HTTP 301: failed to fetch key from ...`.

Marco needs to exempt that path from the forwarding rule so the domain passed to `--domain` serves the file directly. The teammate can then run `mcp-publisher login http` again.